# How to check whether a memory has changed with the Anthropic Terraform provider

The `anthropic_beta_bedrock_memory` data source in the public-beta Anthropic Terraform provider reads a memory, which is a text document stored at a path in a memory store. Its read-only `content` attribute holds UTF-8 text of up to 100 kB (102,400 bytes), but the text is not needed to tell whether the memory has changed.

**Step 1: Read the memory without its text.** When the response uses `view=basic`, `content` comes back as `null`.

```hcl
data "anthropic_beta_bedrock_memory" "check" {
  memory_store_id = "memstore_..."
  memory_id       = "mem_..."
  view            = "basic"
}
```

**Step 2: Look at the two attributes that are always filled in.** Whatever `view` is set to, the data source populates `content_size_bytes`, a Number that counts the UTF-8 bytes of the content, and `content_sha256`.

**Step 3: Hash your local copy and compare.** The value of `content_sha256` is a SHA-256 digest of the content's UTF-8 bytes, written as 64 lowercase hex characters. Because the server does no normalization, a client that hashes the same bytes gets the same value, which makes a staleness check possible. The locally computed hash can also serve as the value of a `content_sha256` precondition when updating the memory.

**Step 4: Identify the current version if you work with versions.** The `memory_version_id` attribute (`memver_...`) names the memory version that holds the current content. Versions carry no flag that marks the latest one, so compare a version's ID with `memory_version_id`.